`Name`, `Description` and `InputSchema` are the `anthropic.ToolParam` fields that define a tool for the Claude API in the Anthropic Go SDK. `Name` is a plain string, `Description` is set with `anthropic.String("...")`, and `InputSchema` is an `anthropic.ToolInputSchemaParam` with `Properties` and `Required`. Each tool is then wrapped by pointer in an `anthropic.ToolUnionParam` for the request's `Tools` field. Below, `GetCoordinatesInputSchema` is a previously built `anthropic.ToolInputSchemaParam`.

```go
toolParams := []anthropic.ToolParam{
	{
		Name:        "get_coordinates",
		Description: anthropic.String("Accepts a place as an address, then returns the latitude and longitude coordinates."),
		InputSchema: GetCoordinatesInputSchema,
	},
}
tools := make([]anthropic.ToolUnionParam, len(toolParams))
for i, toolParam := range toolParams {
	tools[i] = anthropic.ToolUnionParam{OfTool: &toolParam}
}
```